**Page size when listing session threads**

*Can I set limit=5000 on the Managed Agents thread listing? I assumed the default was small and wanted everything in one go.*

No, 5000 is above the allowed range. On List Session Threads (`GET /v1/sessions/{session_id}/threads`, in the Claude API's Managed Agents beta), `limit` is an optional int32 query parameter that sets the maximum number of results per page. Its maximum is 1000.

The default isn't small either. It is 1000, the same as the maximum, so leaving `limit` out already gives you the largest page available. The parameter is only useful for asking for fewer results per page. To get results beyond the first page, pass the response's `next_page` cursor as the `page` query parameter on the next request.